An account, a group, or a service account can receive a role-based access control (RBAC) custom role from an admin, and the Claude Compliance API feed at `GET /v1/compliance/activities` records the assignment. The recipient is called the principal. Its kind appears in `principal_type` as `account`, `group`, or `service_account`, and its tagged ID appears in `principal_id`. The entry also carries `role_id`. These entries use the `RbacRoleAssigned` object and the type `rbac_role_assigned`.